The Zoom plugin's cobrowse-sdk troubleshooting guide includes a fix for agent desk error `30308` (pincode not found) that applies under a specific condition: the Zoom CoBrowse SDK app restarts or uses in-memory state. In that case the guide offers two options. One is to persist the session/PIN mapping. The other is to avoid strict local PIN gating, meaning a hard check against the app's own PIN records, for launching the agent desk.